"Define your ideal chat interaction" is a planning step that comes before building a customer support chatbot with Claude. You outline how and when you expect a customer to interact with Claude, and that outline helps determine the technical requirements of the solution. For your own use case, Anthropic suggests that writing the actual words of the exchange might be useful, since doing so gives a sense of the tone, response length and level of detail you want from Claude.